An upgrade from Claude Max or Ultra to Claude Team ends the link between the Claude Console organization and the Max or Ultra plan. That link is what delivers the plan's included monthly API credits. A Team owner can claim the team's API credits after the Team plan has been active for 7 days.